# Four ways out of a Claude Tag sandbox

A Claude Tag channel session in Slack does its work in a sandbox, one per thread. In an Anthropic-hosted environment, different controls govern different kinds of outside access, and an admin needs to know which control applies to which traffic.

**Commands.** When code in the sandbox, such as `curl`, sends a request through Agent Proxy, the proxy's rules decide the outcome. Agent Proxy is the boundary between the sandbox and everything else, and it has three allow layers: a credential's allowed websites, allowed domains, and the environment's network access setting.

**The fetch tool.** Pages that Claude opens with its built-in fetch tool answer to the environment's network access setting alone. Connectors, blocked domains and domain entries don't apply to those pages.

**GitHub.** GitHub API requests and git operations skip the three allow layers and travel through a separate GitHub proxy.

**Web search.** Search is Anthropic's built-in web search tool. It runs on Anthropic's servers, not in the channel's sandbox. Search requests reach Anthropic the same way the session's model traffic already does, so the sandbox sends nothing new. Agent Proxy rules don't apply to search, and a channel needs no Domains entry for Claude to search the web.

One control looks relevant but isn't. An organization's claude.ai admin settings include a web search capability setting, and that setting governs claude.ai chat. Claude Tag sessions fall outside it, both in channels and in direct messages.